An endpoint engineer at a manufacturer pushed his old device-management profile out again, unchanged, expecting Claude Desktop to drop the Enterprise Admin Console's settings. The devices kept opening the console's configuration.

Redeploying the profile as it was doesn't move a device back. To return devices to MDM or bootstrap server delivery, he deploys the earlier profile with two settings:

- `deploymentMode` set to `3p`
- `disableDeploymentModeChooser` set to `true`

Each device picks up the profile's configuration the next time the app launches. He should leave a key that restricts the deployment mode in the profile afterward, because on Claude Desktop 2.37337.0 or later a device without one goes back to the console's configuration at its next launch without asking the user. Conversations made under the console stay on the device but won't show in the history under the profile.